**When app users must hand-select the JSON from Claude's reply**

Picture a web app that generates AWS EventBridge rules: a user types a description, clicks generate, and expects clean JSON to copy. Copying the whole reply fails if a markdown header sits above the JSON, a ```` ```json ```` code block wraps it, and an explanatory sentence follows it, so the user ends up manually selecting just the JSON. That header, code block and explanation layout is Claude's typical default response to a JSON request. The example comes from the Claude Academy course "Claude with Amazon Bedrock", which does not attach it to a specific model version.